# How to start and stop screen share capture with the Zoom Meeting SDK on Windows

The partner-built Zoom plugin in Anthropic's knowledge-work-plugins repository includes a C++ example for receiving raw screen share frames (YUV420) in the Zoom Meeting SDK for Windows. Frames are delivered to `ZoomSDKShareRendererDelegate`, the example's implementation of `IZoomSDKRendererDelegate`, and `IZoomSDKRenderer` is the object that subscribes to them.

**1. Prepare the controllers.** `initializeShareCapture(IMeetingService* meetingService)` obtains an `IMeetingShareController` and an `IMeetingRecordingController`. If either comes back null, it prints an error and returns. Otherwise it creates the delegate.

```cpp
g_shareController = meetingService->GetMeetingShareController();
g_recordController = meetingService->GetMeetingRecordingController();
g_shareDelegate = new ZoomSDKShareRendererDelegate();
```

**2. Start raw recording.** Inside `startShareCapture()`, this call comes before everything else, because the example states that raw recording is required for raw data access. Any result other than `SDKERR_SUCCESS` ends the function.

**3. Create the renderer** with `createRenderer(&g_shareRenderer, g_shareDelegate)`.

**4. Look up who is sharing.** An ID of 0 means there is nobody to subscribe to, and the function stops there.

**5. Subscribe** with the share data type. Once the subscription succeeds, the example optionally writes frames to disk.

```cpp
SDKError err = g_recordController->StartRawRecording();
if (err != SDKERR_SUCCESS) return;

err = createRenderer(&g_shareRenderer, g_shareDelegate);
if (err != SDKERR_SUCCESS) return;

unsigned int userId = getSharingUserId();
if (userId == 0) return;

err = g_shareRenderer->subscribe(userId, RAW_DATA_TYPE_SHARE);
if (err == SDKERR_SUCCESS) {
    g_shareDelegate->enableFileOutput("share_capture.yuv");
}
```

The logging lines are omitted above, but every `SDKError` is compared with `SDKERR_SUCCESS` just as in the full example.

**6. Stop.** `stopShareCapture()` calls `unSubscribe()` on the renderer first and then `disableFileOutput()` on the delegate, checking that each pointer is set before using it.